Async tools pay off on the Claude Messages API when a custom tool needs minutes. A test run, a build and a job on another system are the typical candidates: the application answers the call as running and supplies the outcome later. Tools that finish in seconds are better served by an ordinary result, which is simpler. The reason is cost in round trips, as a result sent later usually requires another request and a response. The feature is stable on select models, for example Claude Fable 5.2.